# When Sealed Safety Data doesn't reach your bucket, where does it go?

Customer-owned storage in Enterprise Frontier Safeguards (EFS, currently in beta) is meant to keep a workspace's Sealed Safety Data in your own cloud account. Two different situations keep data out of the bucket, and their outcomes are not the same.

**The change hasn't taken effect yet.** Right after a workspace moves to your bucket, its Sealed Safety Data might go to Anthropic-managed storage, because Anthropic's servers don't all pick up the change at once. For that reason you send only test requests until new objects arrive and 10 more minutes pass. Claude Platform has one exception: an existing workspace on Legacy Zero Data Retention (ZDR) that receives its first bucket. During that interval, Anthropic retains no more of the workspace's data than it does on Legacy ZDR.

**The bucket has stopped working.** Here Anthropic-managed storage is not a fallback. Anthropic retries the failed write for a limited time, measured from the request. Restore the bucket within about 46 hours and leave each workspace on it, or the data can be lost. Retries stop by about 72 hours, and Anthropic then deletes the data, which nobody can recover.

Detecting the second situation is up to you. An email might not warn you, and neither might the bucket's status, so watch whether new objects keep appearing under `slab/`. As soon as you notice a failure, tell your Anthropic account team and restore the bucket.